**Best-practice references for Bright Data integration code**

Correct, efficient integration code is what a Claude marketplace listing says a Claude Code agent will write when it has best-practice references at hand for Bright Data's Web Unlocker, SERP API, Web Scraper API, Browser API and Python SDK. Those references are supplied as background skills, and they come with the Bright Data plugin for Claude Code.